Writing a response parser for a documentation-generation agent, an engineer sets aside a field for "the question the fast model sent to the smart model." She also plans a timer to decide when that consultation fires. Neither piece turns out to be needed.

Her agent uses the advisor tool on Claude Platform (beta, header `advisor-tool-2026-03-01`). Once the `advisor_20260301` tool is in the Messages API `tools` array, the executor, meaning the model doing the task, determines when to call it, as with any other tool. The call shows up as a `server_tool_use` block with `name: "advisor"` and an empty `input`.

The empty `input` is by design. The executor signals only the timing, and the server supplies the context by handing the executor's transcript to the higher-intelligence advisor model. Her parser can record that a consultation happened, but there is no question text to extract.